A student who asks about a particular essay, lab report or assignment may need help seeing what the task requires, what its rubric says and how the work can be planned. The Studytote plugin for Claude includes a skill for this case, and its listing attaches a limit: the help is given without doing the work for the student. The skill's name is assignment-coach.